Promptfoo, the tool that runs the evaluation for the Text-to-SQL with Claude cookbook in Anthropic's claude-cookbooks repository, needs node.js and npm installed on the system. It can either be installed with npm or run directly with npx. The cookbook's evaluation guide takes the npx route, so its commands begin with `npx promptfoo@latest`, as in:

```
npx promptfoo@latest view
```